The compiler keeps rejecting `use` lines in a Rust service for a recipe-planning app, because the developer has been guessing where the types for an agent's back-and-forth traffic are kept. In the Rust SDK for Claude Managed Agents, a beta API reached through `client.beta()`, each type sits in the module of its resource. Session events are therefore in `anthropic::types::beta::sessions::events`.

`BetaManagedAgentsStreamSessionEvents` covers what is read from a session's stream, and `BetaManagedAgentsEventParams` covers what the app sends, wrapped in `EventSendParams`. Three more types describe an agent message's content blocks, the permission evaluated for a tool call, and the app's allow-or-deny answer. Aliases keep the long names manageable:

```rust
use anthropic::types::beta::sessions::events::{
    BetaManagedAgentsAgentEvaluatedPermission as Permission,
    BetaManagedAgentsAgentMessageContentBlock as Block,
    BetaManagedAgentsEventParams as UserEvent,
    BetaManagedAgentsStreamSessionEvents as Event,
    BetaManagedAgentsUserToolConfirmationResult as Decision,
    EventSendParams,
};
```

For other types, check the crate's `api.md` and its code rather than guess.